**Running a plugin eval against live MCP servers**

Real MCP server processes in a Claude Code plugin eval execute as your user, beyond the run's sandbox, and Claude can use their tools only after an `--allow-tools` grant. Two modes of `claude plugin eval` (v2.1.269 or later) start them. To keep your mock files answering and launch only the unmocked servers, pass `--allow-real-servers`. To ignore the `mocks/` directory and launch every server the plugin declares, pass `--mocks off`.

```bash
claude plugin eval . --mocks off
```